**Defining resources versus running them in Claude Managed Agents**

An agent config is reusable and versioned, an environment can be shared across agents, and a session is just one run. Integration code for Claude Managed Agents mirrors that difference by keeping two parts clearly apart. Whatever defines the agent and environment goes in the part called setup, whose resulting IDs land in `claude-lock.json`. Whatever runs sessions goes in the runtime code. Copy the needed IDs into the app's own config or env vars once, so the running app does not depend on the lockfile.